**Replacing an issuer's signing key configuration**

Changes to the JSON Web Key Set (JWKS) configuration of a federation issuer in the Claude API are all-at-once: the value sent takes the place of the full existing shape. A federation issuer is a registered external OIDC identity provider, and its key configuration comes in three types, named JWKSDiscovery, JWKSExplicitURL and JWKSInline. The field also permits null and can be left out of a request. It is the `jwks` body parameter of the Update Federation Issuer endpoint.